**Q: What's behind the search in Anthropic's Enterprise Search plugin? I see it mentions skills.**

Skills are one of the components that a plugin in Anthropic's knowledge-work-plugins repository bundles, along with connectors, slash commands and sub-agents. Enterprise Search has three, and together they power its search experience: Search Strategy, Source Management and Knowledge Synthesis.

Each covers a different part of the work. Search Strategy decomposes a query and translates it for each connected tool. Source Management knows which MCP sources (the tools connected through your MCP settings) are available. Knowledge Synthesis combines results from multiple tools into coherent answers.